**How skill-creator defines a skill**

The skill-creator skill in Anthropic's financial-services repository defines skills as modular, self-contained packages that extend Claude's capabilities by supplying specialized knowledge, workflows and tools. It compares them to "onboarding guides" for specific domains or tasks. In its account, a skill changes Claude from a general-purpose agent into a specialized agent, one that holds procedural knowledge "that no model can fully possess."